**Welcome letter to a developer joining the agents project**

Hi Tomasz,

Here is the background on Claude Managed Agents that I wish I had been given in my first week.

The feature is in beta, and its beta header is `managed-agents-2026-04-01`. It is offered on three platforms, each with beta status: the Claude API, Claude Platform on AWS, and Claude Models on Google Cloud (Anthropic managed). The supported models cover the Fable, Mythos, Opus, Sonnet and Haiku families. You will see identifiers such as `claude-opus-5-6`, `claude-sonnet-5-6`, `claude-haiku-5-5` and `claude-fable-5-2`, and the dated `claude-haiku-4-5-20251001` is on the list too.

Our agents use `cloud` environments. Their commands execute in an isolated Linux container on Anthropic-managed infrastructure, and that container already holds a broad set of programming languages, databases and utilities that the agent can use immediately. The alternative is a self-hosted sandbox, which would run on our infrastructure with only what our worker provides. We would not get Anthropic's pre-installed set there.

One tool deserves caution. `docker` is listed among the cloud sandbox's development tools, but its availability is limited. Please don't write tasks that depend on container management until you have confirmed that the step works.

You should also know how long session data stays around. A session is a stateful resource, so its transcript remains until someone deletes it. Managed Agents is not eligible for zero data retention (ZDR). The sole exception is self-hosted Managed Agents under Legacy ZDR, which is not our setup. When you finish a round of experiments, the transcripts are still there unless you remove them.

See you on Monday,
Adaeze